**Choosing columns for a usage table**

A database developer at a publishing house is designing a table to store daily activity for Claude chat projects and needs to know which columns can be empty. The rows come from the Claude API's Get Chat Project Usage endpoint, `GET /v1/organizations/analytics/apps/chat/projects`, which needs a Claude Enterprise plan and a `read:analytics` API key.

Each `AnalyticsProjectActivity` object in the response's `data` array includes these fields:

- `project_id` is the tagged identifier, `claude_proj_...`.
- `project_name` is the project's name.
- `message_count` is the number of messages sent in the project on the requested day.
- `distinct_user_count` counts distinct users. In date-range mode it is recomputed as an exact distinct count over the window, never a sum of per-day values.
- `distinct_conversation_count` counts distinct conversations and is null on aggregated rows where a distinct count cannot be computed.

She lets the conversation-count column accept null.